**Setting up a morning metrics post with Claude Tag. Anything to specify besides which numbers I want?**

Two things: the format and the time zone. A routine in Claude Tag is a scheduled task, here running a data warehouse query and posting the chart each morning. Naming the format keeps every post short, which matters for something that appears daily. Say which time zone you mean as well, so the schedule is tied to the morning you have in mind. A request might ask for signups each morning as a chart with a one-line summary, followed by your team's time zone.